A community garden coordinator wants a simple website for plot holders and a small dashboard of harvest totals. She has no budget for hosting and already does most of her planning in conversations with Claude, so she would like to publish from there.

Tiniest Cloud is a plugin listed in the Claude marketplace on claude.com that addresses this kind of need. According to its listing, it lets users build unlimited apps, websites, dashboards and reports and put them online, free and secure, right from Claude. The link that makes this possible is the Tiniest Cloud connector, which connects to app.tiniest.cloud. Since the listing says "unlimited", both of her projects fall within its claim. To get it, she opens claude.com/marketplace/plugins/tiniest-cloud and selects "Add to Claude", which opens in a new tab.